A nightly agent job that goes missing on the day clocks move forward, or runs two times on the day they move back, was probably scheduled between 1AM and 3AM local time. Cron-driven scheduled deployments in the Claude Managed Agents beta match the wall clock literally. They skip an hour like 2AM when spring-forward removes it, and they fire on both occurrences when fall-back repeats a time. Choosing UTC, or an hour outside that window, is how a job that cannot tolerate either result avoids this DST edge.